By the middle of a night shift, Kwame's alert queue is long, and many of the entries turn out to be harmless. He wants something to sort through them first so that his attention goes to real threats.

Automated triage, the sorting of detections by what needs attention, is one of the jobs of CrowdStrike Charlotte AI, CrowdStrike's Claude-powered agentic security analyst. According to its Claude Marketplace listing, Charlotte AI triages detections, filters false positives and "surfaces only what matters." The listing ties this to how Charlotte AI was trained, "on decisions of elite analysts," and it also claims that Charlotte AI "gets smarter with every threat stopped." For Kwame, the false-positive filtering is the part aimed at the harmless alerts filling his queue.